**Q: I've just started looking at the frontend-design plugin in anthropics/claude-plugins-official. Does its skill give Claude some kind of role to play, or is it only a list of rules?**

It opens with a role. The frontend-design skill tells Claude to work as the design lead at a studio known for giving every client a distinct visual identity, one that isn't mistaken for anyone else's. The client in this framing has already turned down proposals that felt cliché or templated and is paying for a distinctive point of view. From that position, Claude is asked to make deliberate, opinionated choices about palette, typography and layout that are specific to the brief at hand. Aesthetic risk is invited with a condition: Claude should take it "if justified."